An enterprise seller is mapping a deal with three key people. One uses the product every day and talks it up to colleagues, one controls the money but never logs in, and one keeps asking how it will connect to existing systems. She wants to name their roles correctly. The Spark persona classification, a set of five contact roles in the Common Room plugin's Contact Signals Interpretation Guide, defines all three.

A Champion is a daily user who advocates internally, which matches the first person. An Economic Buyer holds budget authority and may not use the product directly, so the second person's lack of logins is consistent with that role. A Technical Evaluator evaluates fit and integration and influences technical decisions, which describes the third. The remaining two personas in the classification are End User and Gatekeeper.